**Why the computer stays awake for some recurring Claude work**

Claude can reach a folder on your machine at an appointed hour only if the machine is switched on, is not asleep, and has the Claude desktop app open. Consider a weekly job in Claude Cowork that reads brand files from a local folder named Brand / System-Source: all three conditions need to hold when it runs. The requirement covers any scheduled task that uses a folder on your computer.